Retiring a Claude model has costs that Anthropic acknowledges. Ongoing and comparative research loses its subject, people attached to a particular model have to switch versions, and risks tied to safety and model welfare arise. Anthropic currently retires older models anyway so that new releases have capacity. Making earlier models public again is a hope without a stated date, while preserving model weights over the long term is a commitment. Details appear in Anthropic's Commitments on Model Deprecation and Preservation.